For a real estate listing writer, Mei builds one dictionary of request options and reuses it for every Claude call. Her new backup path, which fires after a decline, passes that dictionary along untouched. She assumes that a request accepted once will be accepted again.

A retried request gets no special treatment on the Claude API. When code catches `stop_reason: "refusal"` and sends the request to a second model, that model validates it as it would any other request. Acceptance by `claude-haiku-5-5` says nothing about whether `claude-sonnet-5-5` accepts the same settings.

Mei therefore goes through her options and confirms that each one fits the second model, using Anthropic's list titled "Settings to change in your own retry" as her checklist. She keeps a separate set of options per model and tests the backup call on its own with its real settings.